A video editor's assistant, Noor, needs yesterday's recorded interview and has two questions for her team: where in the company's cloud bucket the file lands, and where the storage was switched on in the first place. The company uses BYOS (Bring Your Own Storage), the Zoom Video SDK feature that saves cloud recordings directly to an Amazon S3 bucket.

The Video SDK skill in the partner-built Zoom plugin (anthropics/knowledge-work-plugins) gives the S3 path structure:

```
Buckets/{bucketName}/cmr/byos/{YYYY}/{MM}/{DD}/{GUID}/cmr_byos/
```

After the bucket name come `cmr/byos/`, then folders for year, month and day, a GUID, and finally `cmr_byos/`, so Noor can browse by date. As for the setup location, BYOS is configured at Developer Portal → Account Settings → General → Communications Content Storage Location.